A backend developer new to Anthropic's tools writes `answer = query("List the failing tests")` and expects a finished string. The call is rejected, and he suspects his install is broken.

His install is fine, but the call has two mistakes. The Python Agent SDK declares `query()` like this:

```python
async def query(
    *,
    prompt: str | AsyncIterable[dict[str, Any]],
    options: ClaudeAgentOptions | None = None,
    transport: Transport | None = None
) -> AsyncIterator[Message]
```

The bare `*` makes every argument keyword-only, so the prompt has to be written as `prompt=...`. The return value is an async iterator that yields messages from the conversation as they arrive, rather than one string. He reads it with `async for` inside an async function:

```python
import asyncio
from claude_agent_sdk import query


async def main():
    async for message in query(prompt="List the failing tests"):
        print(message)


asyncio.run(main())
```